**`/widget-preview`: the build-mcp-app widget dev loop**

`/widget-preview` is a plain GET route that Anthropic's build-mcp-app skill uses to serve widget HTML with a fake `ExtApps` shim, avoiding Claude Desktop's quit-and-relaunch cycle. The shim's `connect()` fires `ontoolresult` from a `payload` query parameter:

```ts
app.get("/widget-preview", (_req, res) => {
  const shim = `globalThis.ExtApps={applyHostStyleVariables:()=>{},App:class{
    constructor(){this.h={}} ontoolresult;onhostcontextchanged;
    async connect(){const p=new URLSearchParams(location.search).get("payload");
      if(p)this.ontoolresult?.({content:[{type:"text",text:p}]});}
    getHostContext(){return{theme:"light"}}
    sendMessage(m){console.log("sendMessage",m)} updateModelContext(){}
    callServerTool(){return Promise.resolve({content:[]})} openLink(){} downloadFile(){}
  }};`;
  res.type("html").send(widgetHtml.replace("/*__EXT_APPS_BUNDLE__*/", shim));
});
```

The page opens in a normal browser tab, where ordinary devtools are available.